Less firefighting and more planning is what home care agencies most consistently say has changed for their teams after adopting Zingage. That finding comes from Anthropic's customer case study, which ranks this operational shift as the most consistent change customers describe. The product behind it, Zingage, is an AI agent platform built on Claude that coordinates care and handles back-office operations for home care agencies.